`block.bashCodeExecutionToolResult()` is the first step in finding files generated by code execution in the Claude API Java SDK (non-beta), where `block` is a content block of the response. With `r` as the tool result obtained from it, the steps run in this order:

1. `block.bashCodeExecutionToolResult()`
2. `r.content().bashCodeExecutionResultBlock()`
3. `.content()`
4. `.fileId()` on each item

Check `block.codeExecutionToolResult()` too.